Building an internal dashboard, a frontend developer tried adding a page number to his request for the company's Claude keys and is looking for how the listing actually moves between pages.

The Claude API's List API Keys endpoint (`GET /v1/organizations/api_keys`, a beta organization endpoint) uses cursor pagination: a page is located relative to a particular object, identified by its ID. Two optional query parameters act as the cursor. Given an object ID, `after_id` returns the page of results immediately following that object, while `before_id` returns the page immediately preceding it.

```bash
curl -G https://api.anthropic.com/v1/organizations/api_keys \
    -d 'after_id=apikey_01BcDeFgHjKmNpQrStUvWxYz' \
    -H 'anthropic-version: 2026-10-21' \
    -H "Authorization: Bearer $ANTHROPIC_API_KEY"
```

This request returns the keys that come right after `apikey_01BcDeFgHjKmNpQrStUvWxYz`. Swapping the parameter name to `before_id` would return the page just ahead of it.